Before approving a rollout, Hannah, who manages secrets for her team, wants a map of which process holds which key when agents run on the company's own machines.

For the `openshell-policy` quickstart in Anthropic's claude-quickstarts repository, the three credentials of the `../openshell` demo keep their places:

- **The operator's own credential** creates Claude Managed Agents agents and sessions. The dispatcher never holds it, because `start.sh` drops it. The reviewer service needs it only in `claude` review mode or to send interrupts, and the `stop` and `resume` commands need it for such calls as well.
- **The environment key**, which the host uses to poll for work, stays on the sandbox host.
- **The session token** is the only one a sandbox's workload holds, and each workload has just the token of its own session.

The directory adds two more: the gateway's client certificate and the policy owner's signing key.